**Still answering, but is it still current?**

Each Monday, a script at a wedding-planning startup sends "hello" to every Claude model that the product uses and marks the model healthy if a reply arrives. `claude-fable-5`, which drafts seating charts, passes each time. Yet a teammate insists that it is already an old model.

Both observations can be true, and a test message can't show where a model stands in its life. That standing is called lifecycle status, and Claude Platform lists it for every Claude model, Claude Fable 5 included, on the "Model deprecations" page: https://platform.claude.com/docs/en/about-claude/model-deprecations.

Claude Fable 5's status is Active (legacy). It remains available, while Claude Fable 5.2 is the current Fable model, and Anthropic suggests considering a migration to it. The team adds a look at that page to the Monday routine for each model in use.